`sandbox.allowNewRepositories` is a Boolean Claude Code setting that lets sandboxed commands on macOS clone or create a Git repository in a new folder up to two levels inside your working directory. Both `lib` and `vendor/lib` qualify. A path that starts with a dot, such as `.build/lib`, stays blocked. The key defaults to `false`, belongs in user or managed settings, and requires Claude Code v2.1.346 or later. Turning it on weakens the sandbox.